**Authenticating to an MCP server in Claude Managed Agents (Ruby)**

When a Managed Agents agent needs an MCP server that requires credentials, the secret does not belong in the agent definition. An `mcp_servers` entry gives a type, a name and a URL:

```ruby
mcp_servers: [
  {type: "url", name: "github", url: "https://api.githubcopilot.com/mcp/"}
]
```

The credential for that URL is kept in a vault, a separate credential store. A session brings it in at creation time: in the Ruby SDK, the beta-namespace call `client.beta.sessions.create` receives `vault_ids: [vault.id]`.